A parser that checks only for "null or not null" will misread some cache diagnostics results on the Claude API, because a null can sit at two depths. At the outer level, the whole field may be `null`. One level down, an object may be present while its `cache_miss_reason` is `null`, showing that the comparison with the previous request had not finished. In the third form, `cache_miss_reason` is filled in and names a reason. All three forms arrive in the `diagnostics` field of the response `Message`:

```json
"diagnostics": null
"diagnostics": {"cache_miss_reason": null}
"diagnostics": {"cache_miss_reason": {"type": "system_changed", "cache_missed_input_tokens": 41850}}
```